The ZIP files in a Claude data export can number more than one. Some newer chats may be placed in a separate ZIP file, and in those chats long tool results may be shortened and some details left out. A large export may also split its artifact list across several ZIP files. Each ZIP file should be unzipped into its own folder, because files with the same name may overwrite each other.